"Has my book shipped?" should be a quick question, yet a secondhand bookstore's agent on Claude Opus 5 works through a fixed checklist first. Its prompt also tells it to think inside home-made tags before replying.

Both habits resemble a finding from Claude Code's `/claude-api prompt-audit` command in an example run on a support-desk project targeting Claude Opus 5. The audit said that the reasoning scaffold and the script fought the model rather than steering it. A `<scratchpad>` plus "reason step by step," it reported, is now a request parameter, not prose. It also found that a mandatory 6-step procedure combined with "investigate fully even when the ticket looks simple" forced four tool calls on a "where's my package" ticket.

The bookstore's developer can run the same command, which ships in the Claude API skill, and review the diff that it proposes.